**Code review: an event handler for a Claude Managed Agents chat client**

The Python excerpt below dispatches on event type strings from a Claude Managed Agents (beta) session stream.

```python
def route(event_type):
    domain, action = event_type.split(".")
    return domain, action

def evaluation_finished(event_type):
    return event_type == "span.outcome_evaluation_end"
```

**Comment 1: `split(".")` fails on event deltas.** Persisted events are named `{domain}.{action}`, but the two delta types break that pattern. `event_start` announces that a previewed event has begun generating and gives its `type` and `id`. `event_delta` delivers incremental content and names its target through `event_id`. Handle both before splitting.

**Comment 2: the live preview needs an opt-in.** Deltas are emitted only on stream connections that request them with the `event_deltas` parameter, whether the stream is session-level or per-thread. They also never enter the session's event history, so a reloaded conversation has to be rebuilt from persisted events.

**Comment 3: an ended cycle is not always the end.** `span.outcome_evaluation_end` closes one cycle of evaluating an outcome, the goal that the agent works toward. With a `needs_revision` result, another cycle follows. Treat only `satisfied`, `max_iterations_reached`, `failed` and `interrupted` as final. `span.outcome_evaluation_start` and the `span.outcome_evaluation_ongoing` heartbeat can drive an "evaluating" indicator.

**Comment 4: plan for a rejected `system.message`.** The client intends to send this event to add privileged system-level context. That context covers the accompanying turn and every later one. Not all models accept it, and with an unsupported primary model the API refuses the event with `model_does_not_support_mid_conversation_system`.